**A reason code that needs no handler**

Code that branches on why a Claude API fallback credit (beta) wasn't applied can skip one case. Trying to continue a refused response when the request can't be continued ends in a 400 error whether the redemption mode is `strict` or `best_effort`, so the matching reason, `continuation_excluded`, is never sent back. Error handling covers it instead. A related 400 occurs when a continuation's credit token fails: `strict` mode returns it, and `best_effort` mode does so on models that reject prefill.